**`eligibility_list_not_found`**

`eligibility_list_not_found` is a value of `error.details.error_code` that the Claude API's Download Eligibility List endpoint sends with HTTP status 404. It signals that no version of an eligibility list that the organization can read has the ID given in the `eligibility_list_id` path parameter. Download Eligibility List fetches one version's file; it is in beta and limited to platforms that Anthropic has approved for this.